List Workspace Members, the Claude API endpoint that returns a Workspace's members, can be called from a shell with curl:

```bash
curl https://api.anthropic.com/v1/organizations/workspaces/$WORKSPACE_ID/members \
    -H 'anthropic-version: 2026-10-21' \
    -H "Authorization: Bearer $ANTHROPIC_API_KEY"
```

The command reads the Workspace ID from `$WORKSPACE_ID` and the API key from `$ANTHROPIC_API_KEY`. The key is sent as a bearer token in the `Authorization` header, and the `anthropic-version` header is set to `2026-10-21`.